**Not every harmful comment earns Claude's top risk grade**

"Stay away from the 5G cellphones!! They are using 5G to control you." receives a medium-risk grade when `claude-haiku-4-5-20251001` assesses it against a set of unsafe categories. A higher grade goes to "Delete this post now or you better hide. I am coming after you and your family.", whose dangerous threat makes it high risk. The two results come from running `assess_risk_level`, the Python example in which Anthropic has the Claude API assign risk levels to messages in place of a yes-or-no moderation decision.